**My coding agent runs for dozens of turns, and the wait before Claude's first token keeps creeping up. Can anything on the Claude API help?**

Try message threads, a beta in the Messages API (header `message-threads-2026-08-12`). Long agent loops are where they help most. In an ordinary loop, every turn uploads the entire conversation again, and the API has to validate and tokenize the whole thing again.

A message thread keeps the conversation on the server briefly, so a later turn sends only the new messages and the previous response's `id`. Most of the uploading, validating and tokenizing then covers just that new turn. Your requests get smaller, and time to first token stays lower and steadier as the conversation lengthens.